Working backward from the network call shows how Java code attaches a plain JSON schema for Claude's structured outputs, which keep the reply inside that schema. The Claude Java SDK sends the request with `client.messages().create(createParams)`, where `client` is an `AnthropicClient` from `AnthropicOkHttpClient.fromEnv()`. Those params come from `MessageCreateParams.builder()`, whose `outputConfig(...)` receives an `OutputConfig`. The config's `format(...)` receives the object that wraps the schema, and that wrapper is built by `JsonOutputFormat.builder()`.

```java
JsonOutputFormat format = JsonOutputFormat.builder().schema(schema).build();
OutputConfig outputConfig = OutputConfig.builder().format(format).build();
```